Long chat updates bury the result for a founder who follows the tuning of a Claude-powered wedding-speech helper from her phone. She wants to know which version ran, whether it improved and what was different.

The Claude API eval hill-climbing loop (`/claude-api hillclimb`) reports each round in chat with a one-line headline that carries exactly those things: the variant, the movement in the test score, and the change.

```
v3 test 0.71 -> 0.74, change: <one line>
```

The placeholder is replaced by a one-line description of the edit. The headline comes after the status table has been written to `narrative.md` and after every case has landed. With the full report viewer it is followed by a pointer to `report.html#tab=summary`; with the lite report the markdown status table is pasted under it.